A support lead found two internal pages giving different answers about one feature, and he nearly passed the wrong one to a customer. He wants rules for an assistant that answers team questions in chat.

The Claude Tag guide for startups (November 13, 2026) gives this starter instruction for its "Company brain" use case, posted in a Slack channel where Claude has been added:

```
@Claude remember for this channel: answer questions from our code, docs and past threads, and link your sources. If sources disagree, check the code, give the current answer, and flag the stale doc. If you aren't sure, say so and tag the owner. When a thread reaches a decision, record it in [docs location]. Anything going to a client needs a human check first.
```

Conflicts are settled by checking the code. The lead replaces `[docs location]` with the place where decisions should be recorded, and a person checks anything bound for a client.